**When positive words call for a negative label**

Calling a movie the best one since 'Plan 9 from Outer Space' sounds like praise, yet that film is famously terrible, so a tweet making the comparison is really negative. Anyone prompting Claude to label tweets as positive or negative has to plan for inputs like this, and sample input/output pairs in the prompt demonstrate the right response. The corner case being handled here is sarcasm.